An engineer working on a translation tool for video game dialogue is tired of copying a long-lived secret into every shell he opens. He also works over SSH on a remote machine that has no browser.

For the Anthropic CLI (`ant`), an OAuth profile removes the static key altogether. Running `ant auth login` opens a browser, exchanges the sign-in for a short-lived token and stores a profile on disk.

On the remote host, the `--no-browser` flag covers the missing browser. The CLI prints the authorize URL and then accepts the code back in the terminal.

```sh
# on a laptop with a browser
ant auth login

# on a remote host without a browser
ant auth login --no-browser
```

Both forms are interactive logins meant for development. CI, servers and containers that run unattended use Workload Identity Federation.